# Briefing: scVI for a small multi-donor study

**Situation.** A lab has fewer than 10k cells, collected from several donors on more than one technology, and wants genes that differ between T cells and B cells. The recommendations here come from the scRNA-seq integration reference in the scvi-tools skill of Anthropic's bio-research plugin. scVI is the unsupervised model that it uses for batch correction.

**Covariates.** Categorical variables beyond batch are declared when the data is registered, through `categorical_covariate_keys`, next to the counts layer and the batch key.

**Model size.** Below 10k cells the reference suggests a simpler and more regularized model: 10 latent dimensions, one layer and a dropout rate of 0.2, trained for up to 400 epochs in batches of 64.

```python
scvi.model.SCVI.setup_anndata(
    adata,
    layer="counts",
    batch_key="batch",
    categorical_covariate_keys=["donor", "technology"]
)

model = scvi.model.SCVI(adata, n_latent=10, n_layers=1, dropout_rate=0.2)
model.train(max_epochs=400, batch_size=64)
```

**Testing.** The trained model has a `differential_expression` method, which the reference describes as accounting for batch effects. The argument `groupby` names the grouping column, and `group1` and `group2` name the groups compared.

**Filtering.** Significant genes are those flagged True in `is_de_fdr_0.05` whose `lfc_mean` is greater than 1 in absolute value. Both conditions must hold.

```python
de_results = model.differential_expression(
    groupby="cell_type", group1="T cells", group2="B cells"
)
de_sig = de_results[
    (de_results["is_de_fdr_0.05"] == True) &
    (abs(de_results["lfc_mean"]) > 1)
]
```